**Who validates the output when encryption keys are customer-managed**

A team whose organization manages its own encryption keys, and which relied on the Claude API to enforce tool input and JSON formats on Claude Opus 5, has to take over that validation after migrating to Claude Fable 5.2. The reason is that structured outputs, meaning both strict tool use and JSON outputs, aren't offered for `claude-fable-5-2` under customer-managed encryption keys (CMEK), even though Claude Opus 5 has them in that setup. Two settings come out of each migrated request: `strict: true` and `output_config.format`. Checks written in the team's code replace them.